Priya runs IT for a logistics company on Claude Enterprise. Each time a new department forms, she wants her onboarding script to set up a named group for it in the company's Claude tenant.

The Claude API has a call for this: Create RBAC Group, at `POST /v1/organizations/rbac_groups`. RBAC stands for role-based access control, and the request creates an RBAC Group in the Claude Enterprise tenant. Her script sends a POST with a JSON body that holds the group's name:

```bash
curl https://api.anthropic.com/v1/organizations/rbac_groups \
    -H 'Content-Type: application/json' \
    -H "Authorization: Bearer $ANTHROPIC_API_KEY" \
    -d '{"name": "Fleet Planning"}'
```

The endpoint belongs to the beta organization part of the Claude API, and only Claude Enterprise organizations can use it. Priya's company qualifies.